**My status-specific handlers work for ordinary Claude API calls, but errors that arrive partway through a stream skip them all. Why?**

An error event sent inside a stream has no failing HTTP status to match. Its status is either the 200 that the stream opened with or is missing. In Anthropic's SDKs, such an event therefore never matches a class for one status, such as Python's `RateLimitError`, or a class for one error code, such as `EnforcedSpendLimitReachedError`.

Catch the type that covers stream error events instead: `APIStatusError` in Python and Ruby, `APIError` in TypeScript, `SseException` in Java, `APIStatusException` in PHP, `AnthropicSseException` in C#, or `StreamError::Event(error)` in Rust. Go uses `errors.As(stream.Err(), &apierr)` with an `*anthropic.Error` variable. Then distinguish the errors by checking the error's `type`.